A nonprofit's grant-research agent, built on the Claude API, took 40 turns to assemble one funding report. Its developer added up the text of the finished conversation and compared it with the billed input tokens. The bill was many times larger, and he suspected a bug in his loop.

The loop is behaving normally. Every turn of an agentic task on the Claude API resends the entire growing conversation: the system prompt, the tool definitions and every prior turn. His 40-turn task sent its first turn 40 times, so counting the final transcript once understates the input badly.

Prompt caching is the lever that fits, and it comes before any other cost change. The resending continues, but everything already cached is billed at the model's cache-read rate. That rate is a small fraction of base input and differs by model.